**400 `async_tools_unsupported` when creating a session**

*Session create in Claude Managed Agents returns a 400, and `error.details.error_code` is `"async_tools_unsupported"`. What now?*

You asked for async tools, the feature that lets the agent work while tool calls run, and this session can't have them. The code means that a model doesn't support async tools, or that they aren't offered to you as the caller, or that they aren't offered for the session's configuration. Create the session again without the `async_tools` field. In Python:

```python
session = client.beta.sessions.create(
    agent=AGENT_ID,
    environment_id=ENVIRONMENT_ID,
)
```

The new session runs with async tools disabled, so the agent waits for its tool results before doing anything else. Let your user know about the fallback.